How long do these two credentials last, and can they be viewed again later? An Owner at a moving company asks this while helping an engineer connect the truck-scheduling MCP server to claude.ai.

A Claude Enterprise MCP tunnel has two token types. Each is displayed once, at creation, and each has an **Expires in** choice.

| Token | Lifetime | Risk |
| --- | --- | --- |
| Connect token | Selected by the Owner | Any tunnel client connecting with it can receive any request for the tunnel |
| Setup token | 1 day, unless 7 days is selected | Its holder can add or revoke a certificate authority (CA) on the tunnel |

The Owner copies each token right away and records the connect token's expiry date so that the team can track it. The setup token is skipped when the engineer uses their own certificates. Tokens go to the engineer through the organization's secrets manager.